A museum's web team has already defined its catalog-fixing agent (`agent_abc123`) and a cloud environment for it (`env_abc123`) on Claude Platform. Now they want to launch an actual run from a shell script. In Claude Managed Agents (beta `managed-agents-2026-04-01`), a run is a session, started with `POST https://api.anthropic.com/v1/sessions`. The body names the existing agent and the environment, and this example also sets `async_tools` to enabled:

```bash
curl -X POST https://api.anthropic.com/v1/sessions \
  -H "Content-Type: application/json" \
  -H "x-api-key: $ANTHROPIC_API_KEY" \
  -H "anthropic-version: 2026-10-21" \
  -H "anthropic-beta: managed-agents-2026-04-01" \
  -d '{
    "agent": { "type": "agent", "id": "agent_abc123", "version": 1 },
    "environment_id": "env_abc123",
    "async_tools": { "type": "enabled" }
  }'
```

The response holds the session's own `id`, such as `sesn_abc123`. The team's script records that value for each run.